The import into Claude Desktop on 3P (Claude Desktop on a third-party provider) brings artifacts and Claude-created files over from Claude Enterprise only in part. The final version of an artifact Claude created in a conversation arrives as an output file; earlier versions don't, and a size limit applies. The final version of a file written with Claude's file-creation tool also arrives as an output file. Word, Excel, PowerPoint, and PDF files aren't in exports and must be downloaded from the conversation.